Two documents in Anthropic's list of Claude model documentation have titles that end in "Model Card". The Claude 2 Model Card gives detailed documentation of the Claude 2 models and is found at https://www.anthropic.com/claude-2-model-card. The Claude 3 Model Card does the same for the Claude 3 models, at https://www.anthropic.com/claude-3-model-card. These cover the oldest generations that the Claude Platform documentation lists, and every other listed document has "System Card" in its title.